Every prompt that Sofia sends to her agent opens with the same pasted paragraph: how to build the repository, how to name files, and which architecture decisions to respect. When she forgets it, she has to rerun the job.

In the Claude Agent SDK, project conventions that the agent should always follow belong in a `CLAUDE.md` file, which gives the agent persistent context about a project. Sofia saves the paragraph as `CLAUDE.md` or `.claude/CLAUDE.md` in the working directory, and `settingSources: ["project"]` loads it automatically at session start. In TypeScript:

```typescript
import { query } from "@anthropic-ai/claude-agent-sdk";

for await (const message of query({
  prompt: "Help me refactor the auth module",
  options: { settingSources: ["project"] }
})) {
  if (message.type === "result" && message.subtype === "success") {
    console.log(message.result);
  }
}
```

CLAUDE.md levels are additive with no hard precedence rule, so rules in project and user files should not conflict.